**After a number of runs, can Verity by Codacy show whether our code quality is trending anywhere?**

It can, through the component named `insights`. In the Verity by Codacy plugin, listed in the Claude marketplace, `insights` reports project quality metrics drawn from accumulated run data. It has a second job too, which is managing evolution suggestions for the Standard. The Standard is chosen during Verity's setup, where a project either uses the team's Standard or writes project rules from a repo profile. According to its description, `insights` is meant for when the user asks for quality trends or metrics, or asks whether the Standard should change.